**Q: Auth is off by default in the service I'm auditing. How does Claude Security's Early Reachability Audit handle a program where authentication may not exist at all?**

When configuration decides whether the authentication boundary exists, because authentication is optional or off by default, the Claude Security plugin's Early Reachability Audit records the boundary as configuration-created. The authentication boundary is the code point where the peer's identity is established.

Measurements are then reported under two configurations. One is the default configuration. The other is the boundary-maximizing configuration, defined as the one that enables the strongest authentication the program supports. For a service that ships with authentication off, the audit reports both what holds in that default and what holds with the strongest supported authentication turned on.